The default workspace exists in every Claude Platform organization, alongside any additional workspaces created to separate projects, environments, or teams. It is permanent: renaming, archiving, and deleting are all unavailable for it. It also carries no member list of its own. Whether someone has access to the default workspace follows from the role that person holds in the organization.